The Amazon Bedrock ID prefix and the Microsoft Foundry hosting option are the two settings that affect where Claude Sonnet 5.6 handles a request on those platforms. In `global.anthropic.claude-sonnet-5-6`, the `bedrock-runtime` ID, `global` permits AWS to route traffic worldwide. Restricting traffic to one geography takes that geography's own prefix, and Claude Sonnet 5.6 might not accept it, so confirm the available prefixes before switching. On Foundry, the hosting option chosen at deployment sets the location in which prompts are processed.